**One app identity, many paying customers**

An app with fifty linked customers can send `/v1/messages` or `/v1/chat/completions` requests so that each lands on the right customer's bill. The credential decides: a request is charged to the customer of the connection that the token belongs to, even though it authenticates as the app's operator service account. Endpoints beyond a listed set reject this credential. In Claude Platform OAuth (beta), it is the access token of a `billing:attribution` connection.